**An overview of "Tool use with the Messages API" on Claude Academy**

Claude Academy, at academy.claude.com, offers a course titled "Tool use with the Messages API". Its lessons fall into five groups, listed in this order: "Reliable calls", "Parallel and streamed tool calls", "Tools Anthropic provides", "Costs of tool-heavy requests", and "Quiz and next steps".

The opening group, "Reliable calls", holds two lessons. The first is "Creating tools that Claude picks", whose title points to the question of whether Claude chooses a tool that a developer has built. The second is "Strict tool use: Stop rejecting your own calls", which presents strict tool use as the way for a developer to stop rejecting their own calls.

After the two middle groups, on parallel and streamed calls and on the tools that Anthropic supplies, the course turns to spending. The group "Costs of tool-heavy requests" contains one lesson, "Cut the cost of tool-heavy workflows". It is the last lesson before the quiz.

"Quiz and next steps" closes the course. There is only one quiz, labeled "Quiz 1 of 1" and named "Course quiz", and its listed length is 10 minutes. One more lesson comes after it, "Start fixing your own tools", and the final item in the course outline is a completion badge.